**Q: In the Claude SDKs' platform clients, moving the model name into the URL is treated as ordinary mapping and not as rewriting the caller's request. Do I have that right?**

You do. The CLAUDE.md contributor file of anthropics/anthropic-sdk-typescript says that protocol translation for a platform "is mapping, not rewriting the request." It names the translations it has in mind: `model` goes into the URL, while `anthropic_version` and `anthropic_beta` go into the body. The rule is one that the Claude SDKs share. In the TypeScript repository, the platform clients it applies to live in `packages/{aws,bedrock,foundry,google-cloud,vertex}-sdk` and are released as separate packages.